**Making a working host "official" without losing form submissions**

Claude already posts irrigation schedules to a golf course operator's controller service, because its sandbox, called the environment, allows that host. A developer wants the host listed explicitly.

In Claude Tag, that means an allow domain entry on a Bundle, and it can remove access. A default allow entry permits only `GET`, `HEAD`, and `OPTIONS` on port 443, so `POST` requests can be refused and client certificates can break. Any method or port that must keep working belongs in the match fields. In Python, with the Claude Tag API (beta, Claude Enterprise organizations only):

```python
client = anthropic.Anthropic()

domain = client.beta.organization.claude_tag.bundles.domains.create(
    "capp_011CZkZjLP1cWxj5EtMmdgbq",
    match={
        "hosts": ["controller.example.com"],
        "methods": ["GET", "HEAD", "OPTIONS", "POST"],
    },
    action={"type": "allow"},
)
```

Here `POST` is listed, so the schedule submissions match the entry.